**AI Executive Edge from Quantium: that's a self-paced online course, correct?**

No. AI Executive Edge is a peer-to-peer, in-person masterclass in generative AI (GenAI) for the C-suite, run by Quantium, the Australian AI and data analytics company. Justin Spratt, Quantium's Executive, AI Partnerships, told Anthropic that the company's own leadership team runs the sessions for other CEOs and executives, delivering three hours of practical training directly to them. Quantium has also extended AI Executive Edge to its clients, training their leadership teams to use generative AI in their own roles.